**Fitting more than 200k tokens**

A workload that outgrew the 200k tokens available on Claude Opus 4.5 or Claude Opus 4.1 has more room on Claude Opus 5.6, which handles up to 1M tokens. You don't have to send a beta header to unlock the increase. The larger size is simply the context window that Claude Opus 5.6 provides.